**Do I need to write a cleanup job for Managed Agents sessions, or does Anthropic expire them like message threads?**

Plan on deleting them yourself. In Claude Managed Agents, sessions (`/v1/sessions`) are stateful resources, and their transcripts persist until you delete them. That differs from message threads on `/v1/messages`, whose contents are deleted no more than 1 hour after last use.

Confirm as well that sessions can run in the workspace you intend to use. Under Enterprise Frontier Safeguards (EFS ZDR, a zero data retention arrangement in beta), or with Anthropic Human Review off, Anthropic's Claude Managed Agents service runs sessions only in some workspaces. Managed Agents is not ZDR eligible, apart from self-hosted Managed Agents under Legacy ZDR, and it is not HIPAA eligible.